Someone who wants a codebase, an architecture, a document, a concept, or a git branch or pull request explained as a narrated slideshow can ask their agent to produce one instantly. The Claude marketplace lists a plugin for this purpose, described as a way to "explain anything as an instant narrated slideshow". That plugin is named Explain by Scrimba.